**Q: When my MCP client drops a tool because its header annotation is invalid, can it do so silently, or is it meant to report something?**

It should leave a log entry. SEP-2243, a Model Context Protocol proposal created 2026-02-04 with status Final, covers `x-mcp-header`, the annotation that mirrors a tool parameter into an HTTP header. When a client rejects a tool definition because one of those values is invalid, it SHOULD log a warning that includes two things: the tool name and the reason for rejection.

The requirement levels differ. For clients on the Streamable HTTP transport, excluding the tool from the `tools/list` result is a MUST, while the warning is a SHOULD. Requirements may have changed since finalization, and the current MCP specification is authoritative.